**Why are my Claude Code session titles in German?**

*I chat with Claude Code in German some days and English on others, and now my session titles are a mix. I assumed titles were always English. Can I make them consistent?*

Titles follow the conversation. Since Claude Code 2.1.176 (June 12, 2026), a session's title is generated in the language you are conversing in, so a German conversation gets a German title and an English one gets an English title. To stop the mix, set the `language` setting, which pins a specific language. With it set to the one you prefer, titles no longer depend on the language of each conversation.